Tab names alone cannot distinguish the TRES Finance reports Balance Trends, Asset Balances and Historical Balance Format, since each has `By Asset`, `By Wallet`, `By Platform`, `By Position`, `Cost Basis` and `raw_data`. The `raw_data` columns settle it: Historical Balance Format carries Historical Balance columns (Time Capsule enabled), Balance Trends includes Previous Amount, and Asset Balances lacks Previous Amount. This rule is set out in the tres-report-analyzer skill of the TRES Finance plugin for Claude Code.